The head of a sector team is about to launch research on a company the firm has never written about, and he needs to tell his analysts what "done" means.

First-time comprehensive coverage of a company is the stated use case of the initiating-coverage skill in Anthropic's financial-services repository, and the skill lists six success criteria. A successful initiation report workflow completes all 5 tasks in order, passes all input verifications (the prerequisite checks before a task) and meets all quality standards. It also produces all required deliverables, has numbers that cross-check between outputs, and ends in a publication-ready final report. The output quality the skill aims for is institutional, at the JPMorgan/Goldman/Morgan Stanley level. A report whose figures disagree with the financial model would miss the cross-check criterion.